**Why a person's hooks do not hear the held-verdict line**

The Claude Code engine omits a hook from anything raised from inside that hook. This matters when a log line is emitted during a `tool.check` hook: any hook of the person's that listened for the line would execute within that `tool.check` hook. For that reason, the line telling a person that a verdict stood over their plugin skips the user tier, where installed plugins live. The routing is covered by the `ui.log` row of the sec-default mod.